**Review comments on a resume handler for server-side fallback with Resumable Messages**

A developer describes a handler for Claude API requests that use server-side fallback and enable Resumable Messages (beta, header `resumption-2026-10-08`). The plan has five parts, each followed by the reviewer's comment.

*Plan: "When the fallback model pauses, set `model` to the fallback model and clear `fallbacks`."* Both fields must stay as they were. With `model` and `fallbacks` unchanged, the model that paused carries on with the turn, even when it is the fallback model.

*Plan: "If the resuming request is refused, wait for the fallback to answer."* No fallback happens on a resuming request. Start the turn again after such a refusal. For a turn that paused at `pause_turn`, retrying on another model might be an option instead.

*Plan: "Read the fallback model's paused response back from the message thread."* The thread won't have it, because threads don't store fallback model responses. Resume with that response's token and send the full conversation.

*Plan: "Keep every streamed block."* Skip any block whose close carries `incomplete: true`, and remove it from the display. The `fallback` block takes over its `index`. The refusing model's complete blocks do remain in `content`.

*Plan: "Ignore fallback while a tool call is being written."* A refusal inside a tool call can fall back when Resumable Messages is enabled, so the handler has to cover that case.